A hand-written HTTP wrapper in a bike-shop repair-notes app always adds the company's API key. For per-shop billing, the developer added each shop's token as a second credential, assuming that the narrower one would take priority.

It doesn't. The shop's credential is a Linked billing OAuth access token (Claude Platform OAuth, in beta), which can bill only that shop. When a Claude API request carries both an API key and such a token, the key wins and authenticates the request, so the limit to one shop is lost. The Models endpoints are the exception: there, a request with both credentials can be refused.

The wrapper should send the shop's token as a bearer token in the `Authorization` header and leave out the `x-api-key` header entirely.